# Troubleshooting Claude Security plugin scans in Claude Code

### No live view appears, or it disappeared

In a terminal session, the plugin's mod opens a live view of the scan, shown as a pane or as a band above the prompt. It requires Claude Code v2.1.292 or later, so check your version first. Pressing `Ctrl+X X` once shrinks the pane to a band, and a second press hides the band. To bring the view back while the scan is still running, enter `/claude-security-view`. If it doesn't open at all, see whether **Live scan view** was turned off under `/plugin configure claude-security`.

### The scan stopped before writing a report

Read what the session says. If it reports that safeguards stopped one of the scan's agents, continuing is not possible and you need a new scan. Otherwise, change nothing in your checkout or in the scan's `CLAUDE-SECURITY-<timestamp>/` directory, and enter this in the session that ran the scan:

```text
/claude-security continue the scan
```

When that session has been closed, resume it before entering the command.

### The report for a large repository looks thin

Short reports are partly by design, because a finding is listed only after independent verifier agents have analyzed it. If you still expected more, raise the scan effort (the scan's depth setting) to `high`, run a second scan, or do both. Each of these can report findings that one scan at the default `medium` doesn't.

### Two scans of identical code disagree

This is expected. Scans are nondeterministic, so separate runs over the same code can surface different findings. Run scans regularly.